Salesforce's Meir Amiel told Anthropic, in an interview published December 18, 2026, that "Safety monitoring matters, but how you build it matters just as much." He listed what security leaders have to ask about such monitoring: what data is being analyzed, who can access it, what gets retained, what comes out of the review, and where those signals ultimately live. The goal, Amiel said, should be to strengthen safeguards without giving up the privacy and control enterprises expect.